Six machines were on yesterday's production plan, but the overnight export that a shift lead dropped into the folder has rows for only five. The morning meeting is close, and she needs to know what the report should do about the sixth.

In the Claude for Manufacturing plugin, the `daily-production-report` skill covers this case in its reference on OEE (Availability × Performance × Quality). When an asset in the plan is missing from the data, the skill tells Claude to do three things: name the asset as not reported, exclude it from the plant average, and say that it was excluded.

For the shift lead, that means an average over the five machines with data and a statement that the sixth was left out. The reference's reason is that "A missing asset is not a 0% asset", and a false zero would drag the average down.